**Q: Which models work with Code Mode in Claude Code? Our model setting is just an internal deployment name, so I can't tell what I'm running.**

Code Mode, the experimental Claude Code feature in which Claude writes JavaScript that makes its tool calls, requires Claude Opus 5.5, Sonnet 5.5, Haiku 5.5, Fable 5.2, or a later model. When you select the model by a deployment name or by an application inference profile, that name has to point to one of these models. Ask whoever manages the name which model it points to, and confirm that it is one of those four or later.